Shipping code 28% faster, with high quality standards maintained, was the outcome that Anthropic reported for engineering teams after two weeks on an AI-powered code review platform. That two-week period is the condition attached to the figure. The result appears in Anthropic's customer case study on cubic, a platform that uses Claude to review code.